A research software engineer is puzzled that a long trial simulation is launched in the background instead of being run directly by the agent. The explanation is in the simulation brief of the Clinical Trial Forecast skill, in the anthropics/life-sciences repository. The brief tells the simulation-building agent that its bash tool stops any single command after about 5 minutes, so the run is started in the background with bg.py. The agent's step rules say how.

There is also an overall limit. This command must run end to end in under 60 minutes:

```
python3 simulate.py --n-sims {{n_sims}} --seed 1 --out results.json
```

Here `{{n_sims}}` is the placeholder for the number of simulations. A run that would take longer has to be split into pieces, and each piece writes its own file.